**Does a long instruction file cost space all the time?**

Mateo, a technical writer, is packaging a lengthy style guide and a documentation tool server for his team's Claude Code setup. He starts cutting paragraphs, fearing that the whole guide will occupy space on every turn.

The cost works differently in a Claude Code plugin. His guide would be a skill, meaning `SKILL.md` instructions, and the full text of a plugin's skill or agent enters context only when that skill or agent is used. What stays present on every turn is smaller: the name and description of each skill, agent and command that Claude can invoke on its own. Those tokens still count toward usage. The tool server is an MCP server, and what a plugin's MCP servers add to context per turn is determined by MCP tool search.